Treasury and investment information is covered by four tools available when a Mercury account is linked to Claude. Investment is handled by getInvest and getInvestActivity, while treasury is handled by getTreasury and getTreasuryTransactions. They appear next to account, card and invoice tools such as getAccounts, listCards and listInvoices in the tool list of the Mercury plugin in the Claude marketplace.